**Telling Get File Metadata which file to describe**

To select a file when requesting its metadata from the Claude API, the caller writes the File's ID as the last segment of the URL path. In the route `GET /v1/files/{file_id}`, that segment is a string path parameter called `file_id`, and the Get File Metadata endpoint has no other path parameter. In curl, a shell variable can supply it, as in `https://api.anthropic.com/v1/files/$FILE_ID`.